**Troubleshooting: a mid-conversation effort change fails on Amazon Bedrock**

*Symptom.* A request containing a message such as the one below works on the Claude API but returns a 400 error on Amazon Bedrock.

```json
{"role": "system", "content": [], "output_config": {"effort": "low"}}
```

This message is a per-message effort change, a Messages API beta that sets a new effort level for later turns.

*Check the beta value.* With the InvokeModel API (`bedrock-runtime`), the beta is not sent as a header. The request body must contain this field:

```json
"anthropic_beta": ["mid-conversation-output-config-2026-07-01"]
```

*Check the model.* On Amazon Bedrock, models without the feature, and Claude Opus 5, answer with `Extra inputs are not permitted`. Success on the Claude API does not prove Bedrock support. Claude Opus 5, Claude Sonnet 5.5 and Claude Haiku 5.5 all accept per-message effort on the Claude API, yet none of them appears under Amazon Bedrock or under Amazon Bedrock (`bedrock-runtime`).

*Check which Bedrock listing applies.* The `bedrock-runtime` listing covers six models in beta: Claude Sonnet 5.6, Opus 5.5, Opus 5.6, Fable 5.1, Fable 5.2 and Mythos 5.2. The separate Amazon Bedrock listing covers just Claude Opus 5.5, Fable 5.1 and Mythos 5.1. A request for Claude Mythos 5.1 is supported only on the second listing, while Fable 5.2, Mythos 5.2, Opus 5.6 and Sonnet 5.6 are supported only on the first. Claude Fable 5.1 and Opus 5.5 are the models common to both.